**How to trace guidance from the Zoom plugin's React Native skill back to its origin**

The Zoom plugin is a partner-built Claude plugin, kept under `partner-built/zoom-plugin` in Anthropic's `knowledge-work-plugins` repository on GitHub. It helps choose the right Zoom surface, shape implementations, debug failures and route into the right Zoom references. A developer who wants to check something that its React Native Meeting SDK skill says can follow the materials that the skill names as its basis.

1. **Compare package versions.** The skill drew on a local archive analysis of version 6.7.2 of the Zoom Meeting SDK React Native package. Note whether the app uses 6.7.2 or a different version.
2. **Read Zoom's docs.** The React Native Meeting SDK documentation at https://developers.zoom.us/docs/meeting-sdk/react-native/ was a primary input alongside the package archive.
3. **Look up the module.** Zoom's React Native modules reference at https://marketplacefront.zoom.us/sdk/meeting/reactnative/modules.html was also a primary input.
4. **Consult the crawled copies.** The skill lists snapshots of the docs under `skills/raw-docs/developers.zoom.us/docs/meeting-sdk/react-native/` and snapshots of the reference under `skills/raw-docs/marketplacefront.zoom.us/sdk/meeting-sdk/reactnative/`.
5. **Turn to the related links.** For authentication, the skill points to https://developers.zoom.us/docs/meeting-sdk/auth/. It also points to Zoom's quickstart repository, `zoom/MeetingSDK-ReactNative-Quickstart`. It lists these two as related material and not among its primary inputs.

As an example, a question about a React Native module leads to step 3, and a question about which package release the skill analysed is answered by step 1: release 6.7.2.